**Moving a list of specialists to the Claude Agent SDK**

Kwame's accounting tool on the OpenAI Agents SDK passes each expense to one of two specialists through `handoffs=[...]`. While porting it to the Claude Agent SDK for Python, he needs somewhere to put them. The replacement is a pair of subagents: each specialist becomes an `AgentDefinition`, and the definitions are passed by name in the `agents` dictionary of `ClaudeAgentOptions`.

```python
from claude_agent_sdk import AgentDefinition

approver = AgentDefinition(
    description="Approves expenses under policy limits.",
    prompt="You approve expense submissions that are within policy.",
    tools=["mcp__expense__check_policy"],
)
escalator = AgentDefinition(
    description="Escalates over-limit expenses to a manager.",
    prompt="You escalate over-limit expenses.",
    tools=["mcp__expense__check_policy"],
)
triage_options = ClaudeAgentOptions(
    mcp_servers={"expense": policy_server},
    allowed_tools=["Agent", "mcp__expense__check_policy"],
    agents={"approver": approver, "escalator": escalator},
)
```

`policy_server` is his in-process MCP server, which holds the `check_policy` tool. One behavior changes with the move. The main agent delegates through the `Agent` tool, gets results back and stays in control, whereas an OpenAI handoff ended the first agent's role.